**What comes back after I update an external key?**

*Writing a parser for the response of the Claude API call that edits an external key. Do I get just a status, or the record?*

You get the record. Update External Key (`POST /v1/organizations/external_keys/{external_key_id}`) returns an `ExternalKey` object, the organization's CMEK external key config. An example 200 response has these top-level fields:

- `id`, such as `ekey_01SDCCSbTxrXDpWc1phhtcfK`
- `attachment`, shown as `{"type": "attached"}`
- `created_at` and `updated_at`, timestamps such as `2024-10-30T23:58:27.427722Z`
- `display_name`, such as `prod-us-key`
- `geo`, shown as `"us"`
- `provider_config`, the KMS provider details
- `type`, with the value `"external_key"`
- `user_profile_id`, such as `uprof_01SDCCSbTxrXDpWc1phhtcfK`